# Decision guide: who handles an account task on Claude Team and Enterprise plans

Account tasks on Claude Team and Enterprise plans are divided among Owners, Admins and individual users. Matching a request to the right person is the first step in getting it done.

| Request | Who can do it | Where |
|---|---|---|
| See everyone on the team | Admins and Owners | Organization settings > Organization |
| Rename the team | Owners | Organization settings > Organization |
| Allow another email domain | Owners, if the organization is not using domain capture | "Add or edit domains" under Domains |
| Remove an allowed email domain | Owners | "Update organization email domains" modal |
| Change a person's name | That person alone | Settings > General |

**When someone needs the roster,** either an Admin or an Owner can look it up, since both roles can view the list of all members.

**When the team needs a new name,** send the request to an Owner, who clicks "Update" under the existing name, enters the new one and clicks "Save."

**When members use a different email domain,** first ask whether the organization uses domain capture. Adding domains after account creation is available to Owners of organizations that do not use it. To take a domain off the list later, the Owner opens the modal and clicks the trash can icon to the domain's right.

**When a member's name needs correcting,** pass the request back to that member. Nobody can change another user's name for them, so the member edits their own "Full name" field.